Interns at a cybersecurity training company share a sandbox Google Cloud project, and someone suggests attaching it to the company's Anthropic organization "just to test the process, then undo it." A linked cloud account makes a poor experiment. Once an AWS account, Google Cloud project, or Azure subscription is linked in Anthropic's Verification Portal, programs that the organization is already approved for can apply in it. The step also can't be reversed from the customer's side: unlinking an account, or moving it to a different organization, is something only Anthropic can do. So the company should first decide which accounts are meant to carry its Anthropic programs, such as the Cyber Verification Program, and link only those. If the interns' sandbox shouldn't have the programs, it stays unlinked.